**Q: We can test our riskiest assumption within four months. I believe the Bio-Research plugin's risk skill counts that in our favor. True? Anything else it likes to see?**

True. The Risk Assessment and Assumption Analysis skill in Anthropic's Bio-Research plugin calls this Early Go/No-Go, which applies when the highest-risk assumption is testable in under 6 months. It is one of four green lights, or favorable signs, in Phase 4, Risk Profile Evaluation. Multiple Candidates means the project can succeed with several different outcomes. Graceful Degradation means that if one assumption fails, another provides an alternative path. Risk Distribution means the high-risk assumptions are balanced across the project's timeline.